**Q: I've seen plenty of patches that silence an error without explaining it. Does the `/debug` skill in Anthropic's Engineering plugin address why a bug happens?**

Step 3 of the skill, Diagnose, is devoted to that question. It instructs Claude to form hypotheses and test them, to trace the code path, and to "Identify root cause (not just symptoms)". In the four-step sequence that the knowledge-work-plugins skill lays out, Diagnose comes after Reproduce and Isolate and before Fix, so the root cause is sought ahead of any proposed change. The Debug Report that the skill outputs has a matching Root Cause part, which holds an explanation of why the bug occurs.